# Claude as a Production Debugger

Writing code in an editor is only one of the jobs Claude can do. It can also watch a running production application and fix errors automatically as they occur. The result is an automated debugging workflow that can catch and resolve problems before they affect users.

## The problem it addresses

A production-only error is a failure that never shows up in development and appears only after deployment. The Claude with Amazon Bedrock course illustrates this with a chatbot. On a local machine, the chatbot answered questions and generated spreadsheets of fake data as expected. The same code deployed to AWS Amplify failed silently on identical tests: the spreadsheet request went through, but no data appeared.

## The manual alternative

A developer handling this alone would typically search CloudWatch logs for error messages, work through complex error details and stack traces, figure out why production behaves differently, and then fix and redeploy. The process can be slow, particularly when a cryptic line such as "The provided model identifier is invalid" is buried in extensive log output.

## The automated approach

The manual routine can be replaced by a GitHub Action that runs automatically every day, monitors production, and hands the entire debugging process to Claude. This arrangement brings five benefits:

- **Proactive monitoring:** errors are caught before you know they exist.
- **Time savings:** manual log hunting and debugging sessions are eliminated.
- **Clear documentation:** every fix arrives with a detailed explanation.
- **Review process:** pull requests let you verify fixes before merging.
- **Continuous improvement:** automatic runs catch new issues as they arise.